**Our company set up brand fonts and colors in Claude, but the deck I just made with Claude Slides looks nothing like us. Where should I look first?**

Check which design system is selected. A design system is what lets Claude build a deck in your brand's fonts and colors, and you can see the selection in the message box under + > Design system.

It may differ from what you expected, because Claude uses your own default design system if you've set one. Otherwise it uses your organization's, unless you've turned that off for yourself. To use a different design system for a particular Claude Slides deck, choose it under + > Design system before you send the request.